**Q: Our company reaches Claude through a cloud provider. I assumed task budgets were exclusive to Anthropic's own API. Are we out of luck?**

They aren't exclusive. Task budgets, the advisory token budget for an agentic loop, are in beta through the Messages API on these platforms:

- the Claude API
- Claude Platform on AWS
- Claude Models on Google Cloud (Anthropic managed)
- Claude Models on Google Cloud (Google managed)
- Microsoft Foundry (hosted on Anthropic)
- Microsoft Foundry (hosted on Azure)

What changes between them is the set of models. The Claude API has the longest list, with 15 models, while Microsoft Foundry (hosted on Azure) has the shortest, with six. Confirm that your specific model is supported on your specific platform before adding `output_config.task_budget` to requests.